Dispatchers at a courier company ask a Go-based assistant where a drop-off point lies on the map. The system prompt currently begs Claude to print "LOOKUP:" plus an address, which the code then hunts for with a regular expression.

Tool calling replaces that trick: the function is described to Claude as a tool it can request. In the Anthropic Go SDK, an `anthropic.ToolParam` gives the name, description and input schema. It is wrapped in `anthropic.ToolUnionParam` through `OfTool`, and a slice of those goes in the `Tools` field.

```go
toolParam := anthropic.ToolParam{
	Name:        "get_coordinates",
	Description: anthropic.String("Accepts a place as an address, then returns the latitude and longitude coordinates."),
	InputSchema: GetCoordinatesInputSchema,
}
tools := []anthropic.ToolUnionParam{{OfTool: &toolParam}}

message, err := client.Messages.New(context.TODO(), anthropic.MessageNewParams{
	Model:     anthropic.ModelClaudeOpus5_6,
	MaxTokens: 1024,
	Messages:  messages,
	Tools:     tools,
})
```

`GetCoordinatesInputSchema` is the developer's own `anthropic.ToolInputSchemaParam` value. `OfTool` takes a pointer, and the description is set with `anthropic.String`.